**My Claude Code conversation fills up with log output and search hits whenever I ask it to dig into something on the side. Can it do that digging somewhere else?**

Subagents are built for that. A Claude Code subagent is a delegated worker that lives inside your current session but carries out its side task in a context of its own. When it finishes, it hands a summary back to the conversation that spawned it, so the raw logs, search results, and file contents you'll never look at again stay out of your main thread. Pick subagents whenever you want Claude to be the one who delegates the work and gathers the results, all within a single conversation.